The Workspaces page in the Claude Console lets you confirm Safety Case and Transcript storage for a workspace that uses Enterprise Frontier Safeguards (EFS), a beta feature, on Claude Models on Google Cloud (Anthropic managed). Select the workspace, find **Data retention**, and read **Cases, transcripts**. The expected value is your bucket. Two results call for contacting your Anthropic account team before you send real traffic: the entry is missing, or it shows anything other than your bucket.